Kenji supports a 600-person manufacturer. The OneLogin connection to Claude is configured, and now the design and sales departments need access. Adding each name one at a time would take his afternoon, though he also has two people in finance to include.

Access to the Claude app in OneLogin is handed out in the **Users** tab, and there are two ways to do it. Kenji can assign individual people, which suits the two finance staff. He can also use **Rules**, which assign people automatically based on role or group, and that covers design and sales without picking names by hand.

Assigning people comes after the SAML settings and attribute mapping in the single sign-on (SSO) setup, and before verification with a test login. It applies to Claude Team plans, Enterprise plans and Console organizations with a parent organization.